Second-guessing the order of a new course is easy; knowing what to ask for is harder. A first-year professor wants a map she can click through, one that also offers alternatives. With her syllabus attached, this prompt to Claude asks for it:

```
I'm building a 15-week Intro to Macro syllabus and I keep second-guessing the order. Can you map out which topics actually depend on which — like, what do they need to get first before the later stuff makes sense? I want to see where I have flexibility and where the sequence is locked. If I click a topic, tell me if there's another common way to order it.
```

The prompt requests the dependencies, the split between flexible and locked parts, and alternatives on click. Claude draws the course as a graph in the chat, and clicking a topic shows how major textbooks handle that spot.